In `tres-request-skill-update`, the feedback skill of the TRES Finance plugin for Claude Code, feature requests and improvements share one set of follow-up questions: what problem the change would solve, how the user handles it today, what the ideal experience would look like, and how often the need comes up. New skill ideas have their own set. For those, Claude is told to ask what workflow or task the skill would automate, who on the team would use it and how often, for a concrete example of use, and what data source it would need (TRES MCP, external API or local files).